**Comparison: the two components of the 3D CAD Converter plugin**

The 3D CAD Converter plugin for Claude ships with two parts, Cad Converter and contenta-cad. Its Claude marketplace listing describes them in different ways: one by where it runs, and the other by what it does and when to use it.

| | Cad Converter | contenta-cad |
|---|---|---|
| Focus of the description | Location | Task and occasion for use |
| What the listing says | It runs on the user's computer | It converts 3D CAD and mesh files |
| Tool named in the entry | None | The 3D CAD Converter command-line tool, `cadconvert` |
| Formats named in the entry | None | STEP, IGES, BREP, STL, OBJ, 3MF, glTF/GLB, FBX, PLY |

The entry for Cad Converter is a short label, "Runs on your computer."

More detail is given for contenta-cad. CAD stands for computer-aided design, and the component handles both CAD files and mesh files by means of `cadconvert`. Its description also states a case in which it should be used: a user asks to turn a STEP, IGES or BREP file into STL, OBJ, 3MF, glTF/GLB, FBX, PLY or some other format. In that wording the three formats STEP, IGES and BREP are the starting points, and the longer group contains the targets. The target group ends with "or other formats," so the named ones are not presented as a complete set.